A volunteer coding for an animal shelter wants an agent that drafts adoption listings. She has bounced between sandbox settings, prompt wording and access tokens for an evening without finishing any of them.

Setting up Claude Managed Agents, Anthropic's hosted agent, follows four steps in order, and the Console quickstart follows the same arc:

1. **Describe** the task: what the agent does and what kicks it off (a person, an event or a schedule).
2. **Agent**: configure its tools, skills, model and system prompt.
3. **Environment**: configure the sandbox it runs in.
4. **Session**: start a run.

Tokens wait until the end. A credential is flagged when the agent's design makes it relevant, then collected once at session setup, where it binds through `sessions.create()`.